**Q: We don't run a CLM or any ticketing tool for contracts, it's mostly memos in a shared folder. How does the escalation-flagger skill keep track of what got escalated?**

Recording the escalation is the final workflow step of escalation-flagger, a skill in Anthropic's claude-for-legal commercial-legal plugin, and it covers your situation. A team that uses a ticket system or CLM (contract lifecycle management) approval workflows logs the escalation there. A team without either notes three things in the review memo: that the escalation was sent, who received it, and when. The stated purpose is that "the next person who reads the memo should see the status."